A game studio runs a bug-triage agent on in-house hardware. Its Python handler can already claim a job from the queue, but the developer sees an `id` on the job and another one nested inside it and can't tell which goes where.

In Claude Managed Agents (beta), a webhook handler for a self-hosted worker runs a claimed work item with the Python SDK's `handle_item()`. The work item's own ID is `work.id`, while the ID of the session is `work.data.id`:

```python
await client.beta.environments.work.worker(workdir="/workspace").handle_item(
    work_id=work.id,
    environment_id=environment_id,
    session_id=work.data.id,
    environment_key=environment_key,
    work_secret=work.secret,
)
```

The `work` object comes from `client.beta.environments.work.poller()`. The working directory is set on `worker()`, and the other five arguments go to `handle_item()`. The last one, `work_secret`, lets the worker mount the session's memory stores.